**Nightly job, same style guide every time: inline or upload?**

*Our pipeline checks new articles against one PDF style guide using Claude. Today it base64-encodes the guide on each run. Fine as is?*

That pattern suits the Files API better. With a base64 source, the encoded PDF travels inside the request itself. The Files API lets you upload the document and reference it by `file_id`, and it is the option to choose when a PDF gets repeated use or when you want to avoid encoding overhead. Check your platform before switching. Amazon Bedrock and Claude Models on Google Cloud (Google managed) accept base64 sources only, and on Microsoft Foundry a `file_id` source needs a Hosted on Anthropic deployment.